Save to Spotify is a plugin listed in the Claude plugin marketplace on claude.com. According to its listing, the plugin creates polished audio episodes that include text-to-speech (TTS) narration, rich timelines and cover images. It then saves those episodes to Spotify, and it does so through a command-line interface (CLI) named `save-to-spotify`.